**Why am I getting “Account limit reached” in the Verification Portal? The odd part is that I'm only re-granting access to an account that's already linked.**

The message means that your organization has linked as many accounts as it's allowed on the cloud you picked. Normally, when you want to add another account, you'd ask your account team or Anthropic support to let you link more.

Your case is a variant. Granting access again, after a refresh reports “Couldn’t verify access”, starts with **Link account** and entering the same account, and the limit message can show up when you click **Next**. When that happens, contact Anthropic support and tell them explicitly that this account is already linked.